The model name in the message box is where model switching happens in Claude on iPhone. If the name isn't visible, tap the message box first. Tapping the name opens a list in which you tap the model you want, or "More models" for others. That list also contains "Effort", which leads to the levels that set how much thinking Claude applies to a response. Some models don't have effort levels.